**Finding out when each agent version appeared**

To line up a shift in an agent's behavior with a configuration change, a developer needs the version numbers and their timestamps. The Claude Managed Agents beta keeps a full version history for each agent and returns it in pages. Paging by hand is unnecessary, since the SDK can retrieve all of the pages. Given an existing `agent`, the Python method to iterate over is `client.beta.agents.versions.list`:

```python
for version in client.beta.agents.versions.list(agent.id):
    print(version.version, version.updated_at.isoformat())
```